A checkpoint whose origin line names anything other than your own log gets refused by Anthropic's verifier for the beta Access Transparency transparency log. A checkpoint is the signed statement committing to the log's entries, and the origin is its first line. The expected value is computed locally from your organization UUID. That UUID should come from the Claude Console, since Compliance API responses are the material under test and stay untrusted until verified. You supply it to `axt-verify` through the `--org` flag.